The **Object (principal) ID** of an Azure managed identity is the GUID that an Anthropic federation rule matches when a workload federates with the Claude API. It appears in the Microsoft Entra token twice, as `sub` and as `oid`. The identity may be system-assigned or user-assigned. Look for the ID on the resource's **Identity** page, or, for a user-assigned identity, on the **Overview** page of the managed identity resource. In Entra ID a managed identity has a service principal only, with no app registration.